**`mcp_tool` hooks and named servers (Claude Agent SDK)**

An `mcp_tool` hook calls a Model Context Protocol (MCP) server, and in the Claude Agent SDK it can also name that server. A named server is one that the session's first turn treats specially while waiting for connections. The hook names its server when it is configured on a prompt-submission, tool-use, permission, subagent, task, elicitation, or worktree event. This route works alongside listing the server's tools in `allowedTools` or in a `permissions.allow` rule. Naming had no effect on the first-turn wait before Claude Code v2.1.284.